Dariela runs announcements for a neighbourhood cycling club, and the members follow a Telegram bot for ride times. She already writes most of her notices with Claude and wonders whether she can link the two so that she stops copying text between windows.

A plugin in the Claude marketplace addresses this. MakeBox Telegram Bot MCP, made by MakeBox AI, connects Telegram bots to Claude, and its listing describes the purpose as "safe drafting and publishing." The starting point is outside Claude: Dariela goes to tg.makebox.ai first, where she sets up her bot and her plan. The plugin's marketplace page has an Add to Claude button for bringing it into Claude.